Ingrid automates data entry in an old accounting program, where reaching a row means pressing the down arrow many times. She is implementing keyboard presses for Claude's computer toolset and wonders how one request can ask for several presses.

In the Claude beta Messages API, a key press arrives as a `BetaComputerKeyToolUseBlock`, a `tool_use` block with `name: "key"` and `toolset_name: "computer"`. Its input, `BetaComputerKeyInput`, has `text`, the key or key-combination to press, and an optional `repeat` count:

```json
{
  "type": "tool_use",
  "id": "call_1",
  "name": "key",
  "toolset_name": "computer",
  "input": {"text": "Down", "repeat": 12}
}
```

The `repeat` value is the number of times to repeat the key press. It defaults to 1 and ranges from 1 to 100, so Ingrid's handler presses once when the count is missing and twelve times for this block.